**A teammate says preservation outside our CMEK happens silently and leaves no trace on the customer side. True?**

Your teammate is mistaken. Every instance in which Anthropic preserves records outside a customer-managed encryption key (CMEK) generates a corresponding event in the Compliance API Activity Feed. The event carries a reason code that conveys the purpose of the preservation, so the feed shows both that it happened and why.

Preserved records are held under Anthropic-managed encryption, and preservation is confined to three narrow cases: a legal requirement to retain records, exigent risk of serious harm, or a violation of Section D.4 of Anthropic's Commercial Terms of Service or equivalent terms in another applicable agreement.